`eager_input_streaming` is a per-tool setting in the Claude API that selects how a tool's input is streamed. A value of `true` turns on fine-grained input streaming for that tool, and `false` keeps the standard buffered streaming. Only user-defined tools support the property, so it is unavailable on Anthropic-provided server tools, client tools, and client toolsets. On a tool you define, enabling it is one added field:

```json
"eager_input_streaming": true
```